# Questions and answers: the stopped-proxy check

**What does it prove?** In a Claude Code self-hosted environment that uses the self-hosted Agent Proxy (public beta), sessions shouldn't start while the proxy is stopped. This check confirms that behavior.

**When is it safe to run?** Make it the final check, at a time when no other runner uses the proxy, because an outage can interrupt sessions that are running.

**Does it apply to every runner?** No. Skip it for runners that set `SELF_HOSTED_RUNNER_SKIP_AGENT_PROXY_CHECK=1`.

**What are the steps?** Stop the proxy, open claude.ai/code, and start a session in your self-hosted environment. Read the result, then bring the proxy back up.

**What counts as passing?** Two things have to hold. The session doesn't start, and the text `the self-hosted agent proxy at` appears in the runner's log or in the session's error.

**Where is that text on a VM?** Search the last few minutes of the `claude-runner` unit's log on the runner's VM:

```bash
sudo journalctl -u claude-runner --since '5 minutes ago' | grep 'the self-hosted agent proxy at'
```

**What changes for a new Kubernetes pod?** The pod's init container is the first thing to fail, so the evidence is the pod's status. List the pods:

```bash
kubectl -n claude-runners get pods
```

A status of `Init:Error` or `Init:CrashLoopBackOff`, together with a session that doesn't start, is a pass. The proxy has to be started again in this case too.